The head of human resources at a drug developer is drafting an invitation list for AI training after a successful trial run. His first draft covers only the lab staff who took part, and he wonders whether executives or other scientists belong on it.

According to Anthropic's Enterprise AI Transformation Guide for Life Sciences, they do. The guide advises organizations to "turn pilots into a launchpad for AI upskilling," where upskilling means teaching people new skills for their work. Its reasoning is that scaling success requires building deep AI capability across every role, from the C-suite (the most senior executives) to bench scientists.

Following that advice, he treats the pilot as the starting point of the learning effort and widens the list so that it runs from senior leadership to the scientists doing lab work.